Windows Subsystem for Linux (WSL) is a place where Windows users can install the Claude Platform `ant` CLI. Inside WSL, the curl install command does the job:

```bash
curl -fsSL https://platform.claude.com/install/ant.sh | sh
```

One rule follows from that setup. After you sign in with the CLI inside WSL, for example to get an `org:admin` token for a Claude Console organization, run your code inside WSL too so that it finds your sign-in.